**Which Microsoft account connected an Entra tenant to Claude Enterprise?**

When a Microsoft Entra tenant gets connected to an organization on Claude's Enterprise plan, the audit log keeps the tenant's ID, a hash identifying the Microsoft account that signed in, and the ID of the Microsoft Entra role that account holds. The hash is stored as `signer_oid_hash`, the role ID as `role_template_id`, and the tenant ID as `entra_tenant_id`. All three belong to the event info of one event, named `org_entra_tenant_linked`. Only Enterprise organizations have these logs.